**`webinar:read` and `webinar:write`**

`webinar:read` and `webinar:write` are the two required scopes, or named access permissions, that the REST API webinars reference of the partner-built Zoom plugin (anthropics/knowledge-work-plugins) lists for the Zoom webinar endpoints. The `webinar:read` scope is for viewing webinars. The `webinar:write` scope covers three actions: creating, updating and deleting webinars.